An administrator who wants to split Claude Code token consumption by subagent, skill, plugin or MCP server can group OpenTelemetry data on `agent.name`, `skill.name`, `plugin.name`, `marketplace.name`, `mcp_server.name` or `mcp_tool.name`. Grouping by `model`, `query_source`, `effort`, `type` or `speed` works too, where `speed` is `"fast"` only for fast mode requests and missing on others. The metric that holds all of these, plus the standard attributes, is `claude_code.token.usage`. Its count rises for exactly the requests that raise `claude_code.cost.usage`, the cost counter, and the cost counter's definitions and name redaction rules apply to its attribution attributes.